**I'm new to the Cowork Memory plugin. My guess is that the cowork-mem skill is only for the beginning of a session. Is that all it's for?**

That is half of it. The `cowork-mem` skill in the Cowork Memory plugin provides persistent memory across Cowork sessions, and its description in the Claude marketplace gives it two jobs. It is meant to be used at the start of every session to recall what happened before. It is also meant to be used throughout any session to save important context, such as decisions and file changes. Recall happens at the opening, and saving goes on as the work proceeds.